**Q: Need the exact model IDs that work with Claude's MCP connector for a config allowlist. Does Haiku make the cut?**

Two Haiku models do. The MCP connector (beta), which connects the Messages API to remote Model Context Protocol servers, supports these 20 model IDs:

- **Fable:** `claude-fable-5-2`, `claude-fable-5-1`, `claude-fable-5`
- **Mythos:** `claude-mythos-5-2`, `claude-mythos-5-1`, `claude-mythos-5`, `claude-mythos-preview`
- **Opus:** `claude-opus-5-6`, `claude-opus-5-5`, `claude-opus-5`, `claude-opus-4-8`, `claude-opus-4-7`, `claude-opus-4-6`, `claude-opus-4-5-20251101`
- **Sonnet:** `claude-sonnet-5-6`, `claude-sonnet-5-5`, `claude-sonnet-5`, `claude-sonnet-4-6`
- **Haiku:** `claude-haiku-5-5`, `claude-haiku-4-5-20251001`

Copy the IDs exactly as written. Two of them, `claude-opus-4-5-20251101` and `claude-haiku-4-5-20251001`, carry a date suffix, and the other 18 do not.